**Q: Someone told me the Zoom Video SDK Linux bot example wants the Qt5 libraries copied and symlinked before compiling. Is that right?**

Yes. In the partner-built Zoom plugin from Anthropic's knowledge-work-plugins repository, the Video SDK Linux session-join example does this after extracting the SDK and before building. It copies the Qt5 libraries from `samples/qt_libs/Qt/lib/` into `lib/`, then loops over every `libQt5*.so.5` file and creates an unversioned symlink for it:

```bash
cp -r samples/qt_libs/Qt/lib/* lib/
cd lib
for lib in libQt5*.so.5; do
    ln -sf $lib ${lib%.5}
done
cd ..
```

The shell expansion `${lib%.5}` drops the trailing `.5`, so each link ends in `.so` and points at the versioned file. These commands run from the extracted `zoom-video-sdk-linux_x86_64` directory.